**How does one Claude session pass the baton to the next on a coding project?**

*Chatty version: Monday's session picked an approach, Tuesday's debated it all over again, and I'd love for that to stop.*

The handoff goes through a progress log kept with Claude's memory tool, which persists files between sessions. In the multisession development pattern, a session updates that log before it ends, recording what was completed and what remains. The next session opens by reading the memory files: the log, the feature checklist and the startup script reference that the first session set up.

Tuesday's session then gets the project state back without re-exploring the code base or retracing Monday's decisions. Used this way, memory acts as a recovery mechanism.